The tool type `web_search_20250305` selects the previous version of web search, the server-side Claude API tool that lets Claude search the web. It remains available. What it lacks is dynamic filtering, the feature in which Claude 4.6 and later models (Fable and Mythos included) write and execute code to filter search results before they reach the context window. That feature comes with `web_search_20260209` and later versions.

```json
{ "type": "web_search_20250305", "name": "web_search" }
```